Henrik leads customer support at a ticketing company. He wants his team to check live payments with an AI agent, but before approving anything he has one question: could the agent alter something in the company's live payment account while looking things up?

The Claude marketplace listing for the Checkout.com plugin, which it calls the Checkout.com MCP, answers this. It states that access to the user's Production account is read-only. Within that limit, users can look up four kinds of information there: payment details, payment history, entities and processing channels. The same plugin also lets users explore Checkout.com's documentation and API schemas.

For Henrik's team, that means an agent can look up a ticket buyer's payment details or payment history in Production, and the listing describes that account access as lookup only.